Warp's Claude Marketplace listing names three built-in means of continuous improvement: scorers, observability and self-improvement agents. Teams can use them, the listing says, to improve their factory "with every run". A factory in Warp is a cloud software factory, a group of specialized agents orchestrated to automate engineering workflows such as issue triage, implementation, code review and verification.